Amara's data-analysis agent re-sends its whole list of tool servers each time the user opens another project. She has started writing a diff routine, fearing that each re-send drops the live connection to her database server.

With `setMcpServers()` in the TypeScript Agent SDK, Claude Code does that comparison itself, outside a cloud session. Take a stdio, HTTP or SSE MCP (Model Context Protocol) server that an earlier `setMcpServers()` call added. Named again with an identical config, it keeps its connection and tools, and the result lists it in neither `added` nor `removed`. Named with a changed config, it is reconnected using that config and shows up in `added`, not in `removed`. A server that no earlier call added is added and listed in `added`, or reported in `errors` if Claude Code refuses it. Amara can drop the diff and keep unchanged configs identical.